**Q: Isn't the security idea behind Claude Managed Agents basically that a human reviews what the agent does at each step?**

No. Anthropic argues the opposite for unattended agents. In its November 2026 announcement of self-hosted Claude Managed Agents, it said that when an agent runs unattended inside your code and systems, "you can't rely on a person checking every step, so the limits have to be built into the system itself." From this Anthropic concludes that agent security starts with architecture, and it gives that as the reason it designed Managed Agents around four principles. One example of a built-in limit is restricting an environment to a list of allowed hosts, so that requests to any other host are blocked.